"Claude runs directly in Snowflake, so our customers' governance, context and permissions are already in place as the foundation for trusted insights on day one." The same statement, published by Anthropic on September 23, 2026, added that customers can send part of their Anthropic commitment straight to Snowflake for AI workloads through Claude Marketplace. Its author was Snowflake's Director, Enterprise Technology Partnerships, Omar Bed-Mohamed.